**`cache_creation_input_tokens` and `cache_read_input_tokens`**

`cache_creation_input_tokens` is the Claude API usage field that counts tokens written to the prompt cache when a new entry is created. Its counterpart, `cache_read_input_tokens`, counts tokens retrieved from the cache for the current request. Both describe content located before the cache breakpoint, the point in the prompt up to which content is cached. The difference is timing: the creation field covers tokens being cached now, and the read field covers tokens that were already cached.